Nomura Research Institute (NRI) applies its generative AI expertise across four sectors: securities, banking, distribution and manufacturing. According to Anthropic's case study, NRI's AI Center of Excellence (AI-CoE) coordinates knowledge sharing between the firm's industry teams. That coordination is described as ensuring that solutions are deployed efficiently while security standards are maintained.